Three levels of capability exist for running code in Claude's sandbox, and they accumulate. Shell and file work, meaning Bash commands and file operations, starts with `code_execution_20250825`. Persistent REPL state, plus sandboxed code that calls the request's other tools (programmatic tool calling), arrives with `code_execution_20260120`, although both are unavailable on Claude Haiku 4.5. An unchanged runtime with a revised tool description is what `code_execution_20260521` offers. These are the current versions of the Claude API code execution tool.